Before a weekly review, an ad sales analyst at an online video publisher wants to see playback quality and ad numbers as charts she can interact with, not as long tables. She would also like to watch one of the company's streams without leaving the conversation.

The Bitmovin connector for Claude does both through MCP Apps, according to Bitmovin's listing in the Claude marketplace. With MCP Apps, it visualizes QoE (quality of experience) and ad metrics through interactive charts. It can also stream playback directly in the chat, in either of two streaming formats, DASH or HLS. The analyst can therefore look at the metrics and the video itself in the same Claude conversation, once the Bitmovin connector has been added to Claude.